A clinical operations manager has a calculation showing 85 participants needed in each of two groups, but she knows some will move away or quit. She wants to know how many to enroll. The clinical-trial-protocol skill in Anthropic's anthropics/healthcare repository adjusts sample size for dropout in Section 9.2, to account for participants lost to follow-up, withdrawals and missing data. The protocol shows this formula:

```
Adjusted N = N / (1 - dropout rate)
Adjusted N per arm = [n_per_arm] / (1 - [dropout]) = [adjusted_n_per_arm]
Total enrollment: [adjusted_n_total]
```

The expected dropout rate is typically 15%, and the protocol supports it by citing similar trials that show dropout rates. The adjustment is applied per arm. At 15%, her figure becomes 85 / (1 - 0.15) = 100 per arm, for a total enrollment target of 200.